To see which encryption keys and storage buckets a Google Cloud project has for Claude on Google Cloud's Agent Platform, and what status each region is in, a caller sends a GET request with the project's number in place of `{project_number}`:

```
GET /v1/organizations/providers/google/projects/{project_number}/data_controls
```

The Claude API offers this operation in beta under the name "Get Google-Managed Project Data Controls".